**Archive Service Account (Claude API, beta)**

Archive Service Account is one of the beta organization endpoints of the Claude API. It archives a single service account, which is a named non-human identity within your organization. The method is POST, and the route is:

```
POST /v1/organizations/service_accounts/{service_account_id}/archive
```

The only path parameter is `service_account_id`, a string holding the ID of the account to be archived. Calls need an OAuth access token with the `org:admin` scope, because Admin API keys are not accepted on this endpoint.